**The executor limits whether advice can be read**

Whether an application can read an advisor's guidance depends first on the executor, the top-level `model` that generates most tokens in a request with the Claude API's beta advisor tool. Seven executors may consult a plaintext advisor like `claude-opus-4-8`: three Opus models (`claude-opus-4-8`, `claude-opus-4-7`, `claude-opus-4-6`), two Sonnet models (`claude-sonnet-5`, `claude-sonnet-4-6`) and two Haiku models (`claude-haiku-5-5`, `claude-haiku-4-5`). Claude Opus 5, 5.5 and 5.6, Claude Sonnet 5.5 and 5.6, and all Fable and Mythos executors take encrypting advisors exclusively, so their successful consultations always come back as `advisor_redacted_result`.